Oluwaseun updated Claude Code on the runner image, but a months-old startup script still calls its own pinned copy of `claude`. Nothing reports an error, so he is inclined to leave it.

Silence proves nothing here. Behind the self-hosted Agent Proxy (public beta), self-hosted runners need Claude Code v2.1.352 or later, and that minimum also applies to the `claude` used in wrapper scripts and lifecycle hooks. A `claude` without Agent Proxy support ignores the proxy's address in its environment variables and raises no error, and its sessions can then connect directly.

So Oluwaseun finds every place that starts `claude` and brings each copy to v2.1.352 or later. He also confirms that the image has git 2.31 or later. Runners that use Anthropic-managed git have that feature's own requirements to check as well.